**Deleting an RBAC Group through Claude's organization API: which call, and any catches?**

The call is a DELETE request to the group's path:

```
DELETE /v1/organizations/rbac_groups/{rbac_group_id}
```

One catch concerns groups provisioned by an identity provider, which have the source type `"scim"`. Such a group cannot be deleted via the API while a directory is connected. The API also declines to delete a group when a role attached to it grants owner access. That case returns HTTP status 400 with the error code `rbac_group_grants_owner_access`, and the change has to be made in the organization's admin settings in Claude.